The Claude Tag restriction toggle, labeled **Restrict to roles with Claude Tag access** on the Enterprise plan and **Restrict to your organization** on the Team plan, applies in Slack group DMs too. When no restriction is set, a member who hasn't connected a Claude account can ask Claude in a group DM. The time, spend, and session limits on one-to-one DMs from such members don't apply there.